**Is there a cap on linked AWS accounts for Claude user profiles on Amazon Bedrock?**

Yes. Each AWS account that sends user profile IDs to Amazon Bedrock has to be linked to the Anthropic organization that creates those user profiles, and the Verification Portal limits how many accounts or projects you can link. Google Cloud projects for Claude Models on Google Cloud (Google managed) fall under the portal's limit as well. Once you need to link more than the portal allows, contact your Anthropic account team, who handle requests to link more. Separately from the count, the portal refuses an account or project that another organization has already linked.